**Can I swap `enum` for `const` to get exact casing out of Claude Opus 4.6?**

*A colleague says the casing quirk only touches enums in JSON outputs.*

Your colleague's version is too narrow on both counts. On Claude Opus 4.6 and the other earlier models (Claude Mythos Preview and versions 5.5 or lower), structured outputs doesn't guarantee capitalization for string `const` values any more than for string `enum` values. The mismatch can appear in JSON outputs and equally in strict tool use, meaning tools marked `strict: true`. It typically lands on the first letter of a word that comes after a space, as when `"Conversation topic 3"` is returned as `"Conversation Topic 3"`. No error accompanies it, so make your comparisons case-insensitive.